A browser's logged-in account can change while a user is away approving your app, so linking has to verify it twice. The first check happens when the linking form arrives: the account ID embedded in it must equal the session's account, and your server then saves the session's account ID beside `state`, `nonce`, and the code verifier. The second comes ahead of the token request. A different account or a logged-out browser means an error-page redirect with no code exchange. Both checks belong to the Sign in with Claude beta's procedure for adding Claude to a logged-in account.